Dmitri, a QA engineer on Windows, is tired of entering `DOCS` whenever an MCP server asks for a project key during his Claude Code sessions. He wants a PowerShell script that answers that form and leaves every other question to him.

That script is an Elicitation hook, which Claude Code runs when an MCP server requests user input mid-task. It reads the JSON request from stdin, collects the field names from `requested_schema`, and accepts only when `project_key` is the only field:

```powershell
$request = [Console]::In.ReadToEnd() | ConvertFrom-Json
$fields = @($request.requested_schema.properties.PSObject.Properties.Name)

if ($fields.Count -eq 1 -and $fields[0] -eq 'project_key') {
  @{
    hookSpecificOutput = @{
      hookEventName = "Elicitation"
      action = "accept"
      content = @{ project_key = "DOCS" }
    }
  } | ConvertTo-Json -Depth 3
}
```

Other requests produce no output, so the dialog appears. Dmitri saves it as `.claude/hooks/answer-project-key.ps1` and registers it as a command hook run through `powershell.exe`.